Suppose an application edits earlier turns of a Claude API conversation, a thinking block gets rejected, and the developer patches the editing code. The conversation still fails if its history continues to carry the edit, and resubmitting that history unchanged gives an identical result each time. Keeping history append-only is what stops future conversations from breaking. This is how the 400 `invalid_request_error` for a thinking block "bound to a different conversation" behaves.